Hana is reviewing a colleague's search feature for a gardening app. Claude returns a list of article numbers, and the code uses them directly to look up results. She asks what would happen if an item were not a number, pointed past the end of the list, or exceeded the requested count.

The Python function `rerank_results` in the Claude Cookbook guide "Retrieval augmented generation" (July 2, 2024), which has `claude-haiku-5-5` reorder search results by relevance, checks for all three cases:

```python
relevant_indices = []
for idx in indices_str.split(","):
    try:
        relevant_indices.append(int(idx.strip()))
    except ValueError:
        continue  # Skip invalid indices
relevant_indices = [idx for idx in relevant_indices if idx < len(results)]
reranked_results = [results[idx] for idx in relevant_indices[:k]]
```

`indices_str` is the comma-separated text from Claude's reply. Values that raise `ValueError` in `int()` are skipped, indices that are not below `len(results)` are dropped, and at most the first `k` survive.